**Making a new group in a Claude Enterprise tenant through the API**

An administrator who wants to set up a group of Users in a Claude Enterprise tenant programmatically, rather than have an identity provider provision it, sends a POST request to the RBAC Groups collection of the Claude organization API. The resulting group has source type `"direct"`, which is the type given to groups created via the API. The operation is called Create RBAC Group:

```
POST /v1/organizations/rbac_groups
```